**Odd one: Claude's stream hands me a text block with nothing in it. Did I break something? And what's `index` doing there?**

Nothing is broken. In a Claude Messages API stream (a request with `"stream": true`), a text block opens empty as `{"type":"text","text":""}`. The words come afterward in `content_block_delta` events, whose `delta` has the type `text_delta` and a `text` value. The `index` field appears on all three block-level events, `content_block_start`, `content_block_delta` and `content_block_stop`, so you can key your text buffer on it. The JSON payloads for a block at index 0 look like this:

```
{"type":"content_block_start","index":0,"content_block":{"type":"text","text":""}}
{"type":"content_block_delta","index":0,"delta":{"type":"text_delta","text":"Hello"}}
{"type":"content_block_stop","index":0}
```